**Q: Our meetings run through the Zoom Meeting SDK and they're already over. Where do I go to find out how much one of them used?**

Use the Zoom Reports API. The minutes-calculation guide in the partner-built Zoom plugin (anthropics/knowledge-work-plugins) defines `getMeetingUsage(meetingId)`, which sends two GET requests in parallel through `Promise.all`: one for the meeting report and one for its participants, with `page_size: 300`. Both authenticate with a Bearer access token. In the code, `encodedId` is the meeting ID, double-encoded if it contains a slash.

```javascript
const [meeting, participants] = await Promise.all([
  axios.get(
    `https://api.zoom.us/v2/report/meetings/${encodedId}`,
    { headers: { 'Authorization': `Bearer ${accessToken}` }}
  ),
  axios.get(
    `https://api.zoom.us/v2/report/meetings/${encodedId}/participants`,
    { 
      params: { page_size: 300 },
      headers: { 'Authorization': `Bearer ${accessToken}` }
    }
  )
]);
```